**Microsoft Entra ID as sign-in for your own MCP server (Claude for M365)**

Microsoft Entra ID has no dynamic client registration, which the Claude Office add-ins on third-party platforms require from an authorization server when users sign in to a connector with OAuth. As a result, your MCP server can't declare Entra ID itself as its authorization server. Entra ID can still sign users in indirectly. Operate your own authorization server that satisfies the add-in's OAuth sign-in requirements, and have it redirect users to Entra ID.